**The Tableau plugin for Claude is strictly about workbooks, views and data sources, right? Nothing for users or projects?**

That is too narrow. Tableau's plugin in the Claude marketplace also includes three listing tools for other kinds of objects: list-jobs, list-users and list-projects. As their names indicate, they list jobs, users and projects respectively.

One more tool falls outside the categories you mentioned. It is called get-oauth-token, and its name refers to getting an OAuth token. These four sit in the same tool list as the workbook, view and data source tools, such as list-workbooks, list-views and list-datasources.